The Admin API in Claude Enterprise can be used for setting member spend limits at scale. Anthropic lists it among the product's cost controls, together with spend limits at the org, group and member level, threshold alerts, model defaults and model access. Its listed role differs from that of the Analytics API, which provides usage and cost data, and the Compliance API, which provides audit logs.